With `max_tokens` at 4,000, a valid thinking budget for Claude Haiku 4.5 falls anywhere from 1,024 tokens up to just under 4,000, since the answer needs space below the limit. The number chosen is something the model aims at and may stop far short of; the hard ceiling comes from `max_tokens` alone. That target is the `budget_tokens` field of extended thinking, a deprecated Messages API feature that Claude 4.7 and later models reject.